**Where do mid-conversation system messages stand on zero data retention? I can't tell whether an instruction that "applies from here on" has to be saved somewhere.**

Nothing is stored server-side after the response. A mid-conversation system message is a message with `role` `"system"` placed inside the `messages` array, which makes it a request-shape capability of Claude's Messages API: it changes what a request may contain. The message travels through the standard inference path like the rest of the request.

The feature, which is stable on supported models such as `claude-opus-5-6`, is eligible for zero data retention (ZDR). That eligibility has one qualification: restrictions apply to Covered Models, so check whether the model you call falls into that category.